Before an analysis reaches stakeholders, it can be tested on four fronts: whether the underlying data is sound, whether the calculations are right, whether the resulting numbers are plausible, and whether the presentation is accurate. These four groups (data quality, calculation, reasonableness and presentation checks) make up the pre-delivery QA checklist of `/validate-data`, a skill in the data plugin that Anthropic publishes in its knowledge-work-plugins GitHub repository.